A developer maintains a research agent for a real-estate analytics tool on the Claude API. His log viewer collects the text that the agent writes between tool calls. After he moves to a different Claude model, the viewer shows none of those notes, and he assumes the agent has stopped writing them.

The notes may have moved. On Claude models that write progress updates, the notes between tool calls come back as thinking blocks. Code that looks only at ordinary text would miss them. They still matter for latency, since thinking tokens are written one at a time like any other output.

He first checks the Claude thinking documentation, which lists the models that write progress updates, and reads the migration guidance for his target model. Only then does he test an instruction to drop commentary between tool calls, validating it on an eval because commentary can help long tasks.